**Q: I've got an Admin API key, so I assumed I could use it for `GET /v1/organizations/federation_rules` like any org-level call. Am I missing something?**

An Admin API key won't work there. The Claude API's List Federation Rules endpoint explicitly does not accept Admin API keys, even though its path sits under `/v1/organizations`. What it requires is an OAuth access token carrying the `org:admin` scope.

Swap the key for such a token and send it as the bearer credential in the `Authorization` header. You can get one by running `ant auth login --scope org:admin`, or through a workload identity federation rule.